Marco's build scripts leave notes in `/tmp/scratch.txt`, and he wants Claude Code to update that file without asking. He copied the path from his shell into an allow rule, `Edit(/tmp/scratch.txt)`, and still got a prompt on every change.

The path looks absolute, but Claude Code doesn't read it that way. In `Read` and `Edit` permission rules, a single leading slash anchors the pattern at the settings source, a directory associated with wherever the rule is defined, and not at the filesystem root. In project settings, Marco's rule points to a `tmp/scratch.txt` under the primary working directory. The same trap applies to a pattern like `/Users/alice/file`.

An absolute path takes two leading slashes, so `//Users/alice/file` is the correct form there, and Marco's rule becomes:

```json
{
  "permissions": {
    "allow": ["Edit(//tmp/scratch.txt)"]
  }
}
```